**Q: We've always leaned hard on end-to-end tests because they give the most confidence. I assume the testing-strategy skill in Anthropic's Engineering plugin wants most tests to be end-to-end too?**

It recommends the opposite proportion. The testing-strategy skill uses a testing pyramid with three levels, and end-to-end (E2E) tests sit at the narrow top. The skill agrees that they give high confidence, but it describes them as "Few, slow, high confidence".

Integration tests occupy the middle level, described as "Some, medium speed". Unit tests form the wide base, described as "Many, fast, focused". Under this pyramid the largest share of a suite is unit tests, a smaller share is integration tests, and only a few tests run end to end.